# Troubleshooting: Claude Code ignores my per-signal OTLP endpoint

**Symptom.** You export this variable so that Claude Code sends OpenTelemetry metrics to a local collector, but nothing arrives there:

```bash
export OTEL_EXPORTER_OTLP_METRICS_ENDPOINT=http://localhost:4318/v1/metrics
```

**Expected behavior.** A per-signal endpoint or protocol variable applies to one kind of telemetry, here metrics, and Claude Code normally uses it in place of the generic variable for that signal. The exception is a value you set yourself that conflicts with a destination chosen for you.

**Cause 1: managed settings.** Claude Code v2.1.217 or later drops conflicting developer-set variables at startup when your administrator's managed settings include an `OTEL_EXPORTER_OTLP_*` variable. A managed `OTEL_EXPORTER_OTLP_ENDPOINT` is enough to clear every per-signal endpoint you set, even if the administrator listed no per-signal endpoints at all.

**Cause 2: the program that launched Claude Code.** The desktop app or a self-hosted environment runner can place an OTLP endpoint in the environment it starts Claude Code in. On v2.1.251 or later, Claude Code treats this as it treats managed settings: developer-set variables are removed, and the ones from the app or runner stay.

**Check.** A removal triggered by managed settings logs a warning in the debug log. Write that log to a file and read it:

```bash
claude --debug-file <path>
```

**Rule out the console.** The managed-settings rules above are not the ones to apply if your session exports to the Enterprise Admin Console's collector. On v2.1.331 or later, `/status` shows a **Telemetry** row only for terminal sessions that get their collector from the console.

**Fix.** If managed settings hold the endpoint, ask the administrator to set the metrics endpoint there.